**Billed reviews where Code Review is off**

Charges for reviews can still appear in a place where Code Review has been switched off, because an approval policy is able to start billed reviews there. That policy belongs to Claude Approvals, the check that reports the approvals a GitHub pull request still needs. A team retiring both features avoids this by handling them in order: Approvals goes off first, and Code Review follows.